**We build on Anthropic's API. If a government wants data about our company, who hears from them first?**

Generally, you would be the party Anthropic points them to. When a government seeks data on an API customer or an enterprise customer, Anthropic will generally ask the requester to contact that customer in the first instance. Note the word "generally": this is the usual practice, not a guarantee for every case. It sits within Anthropic's wider commitment to notify users whose data is requested, which does not apply when Anthropic believes notice is legally prohibited or in other rare exceptions, including emergencies or a child at risk of harm.